When a drug is given, for how long, by what route, and how doses relate to meals are all part of explaining how each trial participant's dose is chosen, for both the study intervention and the control product. Timing might be a time of day or an interval, and the route might be oral, nasal or intramuscular. These details belong in Dosing and Administration, Section 6.1.2 of the FDA Clinical Protocol Template in Anthropic's anthropics/healthcare clinical-trial-protocol skill.